**Design note: laying out skills in a multi-package repository for Claude Managed Agents**

This note covers a repository with several packages that will be mounted on Claude Managed Agents (beta) sessions as a `github_repository` resource. Skills are directories containing a `SKILL.md` that the agent consults for matching tasks.

*Placement.* Skills that the agent should know about from the outset go in the root `.claude/skills` directory, one directory per skill:

```
.claude/skills/code-review/SKILL.md
.claude/skills/release-process/SKILL.md
.claude/skills/release-process/scripts/run_checks.sh
src/
```

Supporting files may be nested inside a skill, as `scripts/run_checks.sh` is. The depth rule concerns where `SKILL.md` sits.

*Rejected: grouping by category.* A path like `.claude/skills/tools/code-review/SKILL.md` adds a second level, and the startup scan passes over it. A top-level `skills/code-review/SKILL.md` fails because it lies outside `.claude`, and a lone `.claude/skills/SKILL.md` fails for lack of a skill directory.

*Limited use: per-package skills.* A package may hold its own `.claude/skills` directory, but it is not announced at session start. Such skills can come to light when the agent reads files beneath that package, so this location does not suit a skill the agent needs to know about immediately.

*What the agent sees.* For each root-level skill it gets a name, a description and a sandbox path. It reads `SKILL.md`, with any bundled scripts and resources, when a task matches.

*Naming.* Unique names across repositories are not required. If another mounted repository, or the agent's `skills` array, supplies a skill also named `code-review`, the agent is given both, distinguished by path.